**Q: I just want to know where the output ends up. After running `/semester-handoff` in the legal-clinic plugin, which folder do I open, and do the memos go straight to the new students?**

Open the `handoffs/[semester]/` folder in the plugin's config directory. The `/semester-handoff` skill, from Anthropic's anthropics/claude-for-legal repository, writes each per-case memo and the cohort summary to these paths:

```
~/.claude/plugins/config/claude-for-legal/legal-clinic/handoffs/[semester]/[case_id].md
~/.claude/plugins/config/claude-for-legal/legal-clinic/handoffs/[semester]/_summary.md
```

What happens next depends on the clinic's supervision model, which the skill reads from `CLAUDE.md`. Its last step routes the documents by that model: formal queue, configurable flags or lighter-touch. Under the formal review queue, every handoff memo goes into the queue before release to the incoming student, and the professor approves, edits or returns it.